Execution hours are climbing at a survey-analysis service, although logs show that Claude answered most questions without running a single script. Every request includes the customer's response files and offers the code execution tool, with no web tools.

On the Claude API, code execution used without `web_search_20260209` (or later) or `web_fetch_20260209` (or later) is billed by execution time. Under that billing, including files in a request causes execution time to be billed even if the tool is never called. The reason is that the files are preloaded onto the container, the environment in which the code would run.

Execution time has a 5-minute minimum. The organization's first 1,550 hours each month are free, and later hours cost $0.05 USD per hour, per container. The service can cut the waste by including files only on requests that need computation over the data.